`srt-proxy`, the standalone HTTP proxy in Anthropic's Sandbox Runtime, terminates TLS on CONNECT tunnels and keeps leaf certificates, one for each name, for the 256 names used most recently. Every one of these certificates shares a single key. When a new name appears, the proxy therefore pays for a signature and does not have to generate a key.